**How to gather data for the S&P Global plugin's Sales/BD tear sheet**

The tear-sheet skill in the partner-built S&P Global plugin (anthropics/financial-services on GitHub) includes a Sales / Business Development version, a company briefing for a sales team before a client meeting. Its reference file, `sales-bd.md`, tells Claude to start with three queries, write each result to a file immediately, and follow up if results are incomplete.

**Step 1: profile and financials.** These results feed the Header, Company Overview and Financial Snapshot.

```
[Company] business description overview products services headquarters employees sector industry revenue gross margin last 2 fiscal years
```

Write the results to `/tmp/tear-sheet/company-profile.txt` and the raw financials to `/tmp/tear-sheet/financials.csv`.

**Step 2: strategy and earnings.** This one supplies Strategic Priorities.

```
[Company] most recent earnings call strategic priorities CEO commentary guidance key initiatives
```

Save what comes back in `/tmp/tear-sheet/earnings.txt`.

**Step 3: relationships and news.** Key Relationships and Recent News are built from the third query.

```
[Company] key customers suppliers partners competitors business relationships recent acquisitions partnerships announcements
```

Its file is `/tmp/tear-sheet/relationships.txt`.

**Step 4: judge whether to continue.** According to the reference, three queries are usually sufficient, and for well-known companies they return rich results. A smaller or private company may yield sparse results from the second and third queries. The reference treats that outcome as fine, on the grounds that Claude synthesizes whatever is available into useful framing, so the qualitative parts of the briefing still deliver value.

The plugin's README adds a general warning that generated outputs and data are not guaranteed to be correct and that outputs generated by an LLM should always be verified.